**My Writing style field already has a guide in it that I never approved. Is Outlook's Claude using it?**

Earlier versions of Claude for Outlook built that guide without asking. What happens now depends on whether the chat pane can tell the guide is yours. If it can, it asks whether to use or delete the guide, and reads no mail either way. If it can't, for example because you edited the Voice pattern or Notes lines, the guide stays in the field, is not sent, and Settings says so. One catch: if you removed enough of the guide's labelled lines, the add-in treats what remains as your own text and sends it with chat requests.